**Q: I'm new to all this, and the litigation-legal setup says Box isn't connected. How do I fix that, and am I stuck until I do?**

You aren't stuck. The `/cold-start-interview` skill in the litigation-legal plugin (anthropics/claude-for-legal) tells Claude to explain how to connect anything that shows as not connected, and it uses Box as its example.

In Claude Cowork, go to Settings → Connectors → Add → Box and sign in. In Claude Code, add the Box MCP to your config, or add it via `/mcp`.

The plugin works without Box. The difference is that you paste documents in yourself, whereas a connected Box makes document pulls automatic.